**`toolSearchEnabled` on gateway deployments**

`toolSearchEnabled` was changed in Claude Desktop v1.40609.0 (2026-08-27), among the updates for third-party (3P) deployments. On gateway deployments, the key from then on enabled tool search alone. It did not bring in the other experimental Claude Code betas, which stayed suppressed even with the key turned on.